Drivers waiting at a warehouse gate message a check-in assistant from their cabs, and the line backs up while they wait for replies. The developer has already trimmed the instructions and is willing to pay more for speed.

Fast mode is the option to look at in Claude Managed Agents (beta). It is switched on in the agent's configuration by passing `model` as an object and setting `speed` to `"fast"`:

```python
agent = client.beta.agents.create(
    name="Gate check-in assistant",
    model={"id": "claude-opus-5-5", "speed": "fast"},
)
```

Two conditions apply before he ships this Python change. The chosen model must be one that supports fast mode on Claude Managed Agents, so the model should be picked first and the setting added second. Fast mode also carries premium pricing, which belongs in his cost estimate for the gate.